**Scoring a classification test factor by factor**

Anthropic's claude-for-legal repository on GitHub includes an employment-legal plugin with a skill called worker-classification, invoked as `/employment-legal:worker-classification`. It assesses a proposed working arrangement before the engagement begins. In Step 3, the skill instructs Claude to take each classification test found through research and apply it to the facts gathered at intake. Every factor or prong (a single element of a test) receives its own score. Summarizing is ruled out, because the attorney needs to see which factors are clean and which are problems. The factors themselves come from the researched test and never from the skill file.

Each test gets a write-up in this shape:

```
Test: [name of test, per research]
Purpose: [what this test governs — federal tax / state wage-hour / UI / etc.]
Source: [pinpoint cite to statute/regulation/case]
Currency: [verified as of date]

| Factor / prong | Intake facts | Signal / pass-fail |
```

Below the table comes the structure of the test, stated from research rather than memory: multi-factor balancing, conjunctive (each prong must be satisfied) or hybrid. The result is Employee-leaning, IC-leaning (toward independent contractor), Fails prong X, or Uncertain because of a contested prong.

That last result exists because some prongs are heavily contested in case law and sensitive to facts. The skill tells Claude to name such prongs and not paper over them, since stating a test does not settle how it applies. Prongs that call for attorney judgment, or that have generated recent litigation in the jurisdiction, are flagged.

Tests can also disagree by purpose. A worker might be defensible as an independent contractor for federal tax yet fail a state wage/hour test. Claude is then to state the split explicitly and name the controlling purpose and jurisdiction.